**Quick one: can I give Claude Code another folder just for today without touching any settings file?**

Yes. Pass the `--add-dir` flag when you start Claude Code, and the directory is granted at runtime with no settings edit:

```bash
claude --add-dir ../shared
```

The `/add-dir` command adds a directory too. With either one, Claude can read and edit the files in that directory, and the directory's skills load. Its CLAUDE.md and `.claude/rules/` files are the exception: they load only when the `CLAUDE_CODE_ADDITIONAL_DIRECTORIES_CLAUDE_MD` environment variable is set. The flag suits one-off access, while a directory that your whole team needs belongs in the `additionalDirectories` setting in a committed `.claude/settings.json`.